**Q: I changed Claude models and left my short prompt alone. Now it shows no cache reads. I thought the minimum size for caching was the same everywhere?**

It is not. In Claude API prompt caching, the minimum cacheable prefix length is set per model. A short prompt that cached on your old model may be too short on the new one. The reverse also happens: a prompt that never cached before may start caching after a switch.

Re-check after any model change. Look up the new model's minimum, then send one representative request twice, byte-identical, and see whether `cache_read_input_tokens` on the second response is above zero.